Someone looking through the Claude marketplace on claude.com for a plugin that inserts icons will find one from the company Streamline. That plugin goes by the name Streamline Icons. The marketplace credits Streamline as its maker and shows the mark "Anthropic verified" on its listing.